"Invalid address" on a Claude API OpenTelemetry destination likely means that the endpoint's hostname doesn't exist or doesn't resolve to a public IP address. Don't confuse it with "Temporary DNS failure", whose likely cause is a failed DNS lookup of the hostname, for example when the hostname's DNS server returned an error. The API retries a delivery later, a limited number of times, after either a DNS failure or an invalid address.